Replacing a retired Sonnet does not mean stepping to the next version number. A Claude API user who asks for "sonnet 4.5" is naming a model retired on Anthropic-operated platforms (Amazon Bedrock's `bedrock-runtime` still serves it), and the suggested ID is `claude-sonnet-5-6`, Claude Sonnet 5.6. The ID `claude-sonnet-4-6` is the match when someone asks for Claude Sonnet 4.6 by name.